**Where does the resume limit go in the Python SDK?**

*I tried to find a retry-style argument on `stream()` for Resumable Messages. Is the cap set per call?*

It goes on the client. Pass `BetaAutoResumeMiddleware` when you construct `Anthropic`, and `max_resumes` limits the resuming requests of each turn:

```python
from anthropic import Anthropic, BetaAutoResumeMiddleware

client = Anthropic(middleware=[BetaAutoResumeMiddleware(max_resumes=3)])

with client.beta.messages.stream(
    model="claude-opus-5-6",
    max_tokens=32768,
    messages=[{"role": "user", "content": "Write a long handbook on Linux networking."}],
) as stream:
    response = stream.get_final_message()

print(response.stop_details)
```

The middleware enables this beta feature and sends its header, so the call needs neither. Each request is billed. Inspect `response.stop_details` afterward, because the response can still be unfinished if the turn uses up the limit or gets no token.